**`session.thread_created`, `agent.thread_message_sent` and `agent.thread_message_received`**

These three events report coordination in a Claude Managed Agents multiagent session (beta header `managed-agents-2026-04-01`), where a coordinator agent delegates work to child agents. All three appear only on the primary thread, which is the coordinator's thread. `session.thread_created` fires when a child spawns and carries `session_thread_id` and `agent_name`. `agent.thread_message_sent` fires when the coordinator hands off a task and names the recipient in `to_agent_name`. `agent.thread_message_received` fires when a child reports back and names the sender in `from_agent_name`. A child's own thread stream does not deliver them.